Eligibility for zero data retention (ZDR) and eligibility for HIPAA are separate statuses on Claude Platform, and one feature can hold the first without the second. Automatic summarization in `/v1/messages` with `context_management` is such a case: it qualifies for ZDR, subject to Covered Models restrictions, and does not qualify for HIPAA. That feature is threshold compaction, currently in beta.